# Worked example: updating a PowerPoint chart from Excel with Claude

Priya, on a Claude Pro plan and signed in directly with her Claude account, wants a PowerPoint chart updated with the latest figures from an Excel workbook. She uses the Claude for M365 add-ins, which let Claude read from one Microsoft 365 app and make changes in another.

**Setting up.** Priya opens both the workbook and the presentation herself. In Excel, PowerPoint, and Word, Claude can read and write only the files that are open at the time, so a closed deck could not receive the update. She works on Windows and activates the Claude add-in in each app from Home, Add-ins. On a Mac, the equivalent path would be Tools, Add-ins.

**Making the request.** From the Excel add-in she asks Claude to update the revenue chart in the open presentation with the current quarterly numbers.

**Looking too early.** A moment later she glances at PowerPoint and finds the chart unchanged. Claude handles open files in sequence, one after another, so the target file may not show a change while an action is still under way. The right response is to let Claude complete what it is doing and look at the presentation afterward.

**Following up.** Suppose Claude has finished and the chart still shows the old numbers. Priya's next move is a short instruction asking Claude to refresh or re-read the file, which is sometimes needed before the change appears.

The order of her checks matters: first confirm that both files are open, then wait out the current action, then inspect the slide, and only after that request a refresh or re-read.